The `organization_id` query parameter of Get Plugin Marketplace, an endpoint of the Claude API's beta Plugins API for Claude Enterprise organizations, selects which organization to read, and a bad value fails in one of two ways. A value that is neither a UUID nor an `org_`-prefixed ID returns a 400. An organization that is not a child of the key's parent organization returns a 404, and so does an organization where the Plugins API is not available.